When an application on the Claude API needs responses without up-front thinking, the choice of model matters, since some models always think. In the Opus family, five models can turn thinking off: `claude-opus-5`, `claude-opus-4-8`, `claude-opus-4-7`, `claude-opus-4-6` and `claude-opus-4-5-20251101`. The Sonnet options are `claude-sonnet-5-5`, `claude-sonnet-5` and `claude-sonnet-4-6`. For Haiku, both `claude-haiku-5-5` and `claude-haiku-4-5-20251001` support it. Together these make up the ten models that support the feature for turning off thinking.